**How to set a custom retention period for a Claude Enterprise organization**

This procedure applies to the custom data retention controls of the Claude Enterprise plan, which determine how long chats and projects are stored.

**Before you start.** Check your role. Only a user with the Primary Owner role or the Owner role can set custom retention periods for the organization.

Next, work out the period in days. The shortest period allowed is 30 days. Every month is counted as 30 days regardless of the calendar, which makes a three-month period exactly 90 days.

**Steps**

1. Log in to your Owner account on the Enterprise plan.
2. Set the retention period that you want, keeping it at 30 days or longer.
3. Save your changes.

**Warning about step 3.** Saving acts on existing data right away. Whenever you modify the retention settings, any data that falls outside the new period is deleted immediately upon saving, and the deletion is permanent. If you save a 90-day period, for example, data that already lies outside those 90 days is removed at that moment, so confirm the number before you save.

**Afterward.** Claude automatically tracks all retention-related actions and changes in audit logs, so no separate step is needed to record what you did. You can open these logs to monitor changes to the retention settings as well as data deletion events.